Who should promote a new line of running socks? Hana, a marketing coordinator at an athletic wear company, has to find people who make short videos, decide which of them suit the product, and draft messages inviting them to promote it on TikTok Shop.

The Claude marketplace listing for AfterShip Channels for TikTok Shop describes support for each of those three steps. According to the listing, the plugin helps sellers discover relevant creators and influencers for affiliate promotion, which is promotion of products through outside partners. It helps them find the right partners for their products and video content. It also helps them prepare creator outreach, the messages that invite creators to take part. The listing presents all of this as "a native part of your AI workflow", so Hana would do the work from inside Claude.